**Code review: timeout settings that do not do what the author intended**

A pull request configures a TypeScript Agent SDK call this way:

```typescript
import { query } from "@anthropic-ai/claude-agent-sdk";

const result = query({
  prompt: "Analyze this code",
  options: {
    env: {
      ...process.env,
      CLAUDE_CODE_MAX_RETRIES: "50",
      CLAUDE_STREAM_IDLE_TIMEOUT_MS: "60000",
    },
  },
});
```

**Placement is correct.** API timeouts and stall detection are driven by environment variables that the Claude Code CLI subprocess reads, and the `env` option of `query()` is how they get there. The string values are right as well.

**`"50"` exceeds the cap.** `CLAUDE_CODE_MAX_RETRIES` is the maximum number of API retries. Its default is `10` and it is capped at `15`, unless `CLAUDE_CODE_RETRY_WATCHDOG` is set on Claude Code v2.1.199 or later. Remember that each retry gets its own `API_TIMEOUT_MS` window, the time allowed for response headers, so more retries can mean a longer total wait.

**`"60000"` has no lowering effect.** `CLAUDE_STREAM_IDLE_TIMEOUT_MS` belongs to the stream watchdog, which aborts a response whose body has stopped streaming. The variable defaults to `300000` and is clamped to that minimum. It can go up but not down, so this line should be removed.

**The description's goal needs another variable.** The author wants stuck subagents cut off sooner, and that is the job of `CLAUDE_ASYNC_AGENT_STALL_TIMEOUT_MS`. Left unset with the stream watchdog on, it equals the idle timeout plus 5 minutes, `600000` unless the idle timeout is raised. With the stream watchdog off it is `600000`, and before Claude Code v2.1.257 it was `600000` in every case.

Suggested replacement:

```typescript
env: {
  ...process.env,
  API_TIMEOUT_MS: "120000",
  CLAUDE_CODE_MAX_RETRIES: "2",
  CLAUDE_ASYNC_AGENT_STALL_TIMEOUT_MS: "120000",
},
```